**Cache reads and cache writes: two rates in one Claude request**

Prompt caching on the Claude API splits a turn's input between two prices. The prefix, which is the repeated leading part of the conversation, is billed at the cache-read rate instead of the input price. That rate differs by model and comes to a tenth of the input price or less. Only the content new in that turn is billed at the 1.25x cache-write rate. The conversation is still resent in full, but the cached part processes faster.